**I look after Claude Code for our team. What should I do so auto mode keeps checking actions after the February 2027 change?**

Finish three things before February 16, 2027. First, update every Claude Code install you run to v2.1.345 or later; from that date, an earlier version can show a permission prompt, a denial, or a request error. Second, follow the steps that stop approval prompts or denials behind a gateway: have the gateway pass the server's checks through, remove `CLAUDE_CODE_AUTO_MODE_SERVER=0` if it's set, remove `CLAUDE_CODE_DISABLE_EXPERIMENTAL_BETAS=1` if the gateway doesn't need it, and restart Claude Code, because `/clear` isn't enough. Third, test each setup on v2.1.345 or later to see whether the server actually checks it.